**Four query names that block proxy startup**

Trying to mask `alt`, `predefinedAcl`, `uploadType`, or `x-id` in Anthropic's request check keeps Claude Code's self-hosted Agent Proxy from starting. Changing the capitalization makes no difference, so `uploadtype` and `X-ID` are refused just like the original forms. Check for these four query parameter names before you set the `SELF_HOSTED_AGENT_PROXY_REDACT_QUERY_KEYS` environment variable and restart the proxy.